A clinical project manager is proofreading the citations in a draft protocol. He needs to know how earlier studies should be identified, which style journal articles follow, and what to do about a manufacturer document he does not have yet. The clinical trial protocol skill in Anthropic's life-sciences repository on GitHub sets these conventions for Section 11 (References).

Similar clinical trials carry their ClinicalTrials.gov NCT identifier, in this template:

```
[Authors]. [Title]. [Journal]. [Year];[Vol]:[Pages]. ClinicalTrials.gov Identifier: NCT[number].
```

Background literature, meaning key publications on the disease, the intervention's mechanism and prior studies, uses AMA or Vancouver style. Intervention documentation covers the Investigator's Brochure or IFU (Instructions for Use) and a device's technical specifications, and the skill tells Claude to mark such entries TBD if needed. The manager's missing document can therefore appear with a TBD mark.